**Decision guide: which IronFlock plugins to add to Claude**

The Claude marketplace lists a plugin named IronFlock and mentions an optional companion named IronFlock Appliance. Three questions help decide what to add.

**Do you want Claude to reach IronFlock in the cloud?**

If so, the IronFlock plugin is the one built for that purpose. It links Claude to cloud-hosted IronFlock, and you authenticate by signing in through your browser.

**Does your task fall within what the plugin handles?**

According to its marketplace listing, the IronFlock plugin lets you work with devices, apps, alarms, logs and project data. A task involving an alarm, a device or a set of logs in IronFlock belongs to that list, and so does one involving an app or a project's data.

**Do you also have a local installation of IronFlock?**

When IronFlock is installed locally and you want Claude connected straight to it, add the IronFlock Appliance plugin. That plugin supplies a direct connection to the local installation. Because it is optional, you can leave it out if the cloud connection is all you need.

**Resulting choices**

- For IronFlock in the cloud, use the IronFlock plugin with browser sign-in.
- For a direct link to a local installation as well, add the optional IronFlock Appliance plugin to the IronFlock plugin.